**What a slash command's help screen can show**

To tell a user how to invoke a Claude Code slash command that has subcommands, a help screen can give the syntax under USAGE, the choices under SUBCOMMANDS and sample calls under EXAMPLES. Every subcommand gets a single descriptive line next to any argument it accepts. Deeper help is left to `/command [subcommand] --help`, and the frontmatter signals the expected input:

```markdown
---
description: Main command with help
argument-hint: [subcommand] [args]
---
```

Sample calls include `/command init my-project` and `/command deploy staging`. This arrangement is the built-in help template in the documentation-patterns reference of the command-development skill in Anthropic's plugin-dev plugin.